**Setting up my team in the Claude Console. What kinds of access can I give people?**

The Claude Console uses role-based access, meaning each person gets a role, and the role determines what they can see and do. There are six distinct roles:

- User
- Claude Code User
- Limited Developer
- Developer
- Billing
- Admin

Each one comes with its own set of permissions and capabilities, designed to help teams manage their API access securely. For example, User cannot view API keys, Limited Developer and Developer can manage API keys, Billing can manage billing details, and Admin can manage users and their role assignments. Pick the role for each teammate based on what that person needs to touch.